**Q: A colleague told me "Company 101" in Anthropic's initiating-coverage template is just a one-page blurb about the business. True?**

No, the one-page item is only its opening piece. The Equity Research Initiation Report Template in the anthropics/financial-services repository applies the label "Company 101" to pages 8-19. Those pages start with a Company Description of one page. Its Overview runs 3-4 paragraphs describing what the company does in plain English, how it makes money, who its customers are, its geographic presence and its scale/size metrics. The same page also carries a Business Model Diagram/Visual that shows how the company creates value. Longer parts follow, beginning with Company History (2-3 pages) and Management & Ownership (2 pages).